A support bot for a hospitality-supplies wholesaler receives tickets that quote a plugin ID. To show the agent which plugin is meant, the bot pages through the whole inventory until the ID turns up, and that gets slower as staff add more plugins.

The Plugins API, available to Claude Enterprise organizations only, has a direct lookup. `GET /v1/organizations/plugins/{plugin_id}` returns the one plugin with that ID, so no scan of the list is needed. The call needs an Enterprise Admin API key with the `read:plugins` scope. In the Python SDK the method is `retrieve`, and the plugin ID is its argument:

```python
import anthropic

client = anthropic.Anthropic()

plugin = client.organization.plugins.retrieve("plugin_01Hq3vX8kZcN2mB7pR4tY9wL")

print(f"id: {plugin.id}")
print(f"name: {plugin.name}")
```